A scheduled deployment that already exists in Claude Managed Agents (beta) can be given a $20 limit per run without being recreated. Express the dollars as cents in a string, here `"2000"`, pair that with the currency `"USD"`, and send it through the Python SDK's deployment update method:

```python
updated_deployment = client.beta.deployments.update(
    deployment.id,
    budget={"type": "limit", "max_list_cost": {"amount": "2000", "currency": "USD"}},
)
amount = updated_deployment.budget.max_list_cost.amount
```

Reading `updated_deployment.budget.max_list_cost.amount` from the result confirms the stored cap. The call that does the work is `client.beta.deployments.update`, with the deployment ID as its first argument.